`read_console` and `read_network`, optional members of the Claude API's browser use tool (`browser_toolset_20260801`), return content that the webpage controls. Their console and network entries often hold secrets, such as tokens embedded in request URLs. Before your application returns a result from either member, it should do two things: redact credential-like values that you don't want in Claude's context, and truncate entries that are very long. Both steps belong in your executor, the code that runs Claude's browser calls against your own browser automation.